**`_meta` on MCP requests**

`_meta` holds request metadata in the Model Context Protocol (MCP) 2026-07-28 specification, and every request MUST include its required fields. The metadata uses keys such as:

```text
io.modelcontextprotocol/protocolVersion
io.modelcontextprotocol/clientInfo
io.modelcontextprotocol/clientCapabilities
```

The rule applies to both requests in a Multi Round-Trip Requests (MRTR) exchange, the pattern in which a server asks for more input and the client retries. The initial request needs the required `_meta` fields, and so does the retry.